Fallback credit reaches Microsoft Foundry (hosted on Azure) with this availability:

| API | Status | Opus models | Sonnet models |
| --- | --- | --- | --- |
| Messages API | Beta | Claude Opus 5.5, Claude Opus 5 | Claude Sonnet 5.6, Claude Sonnet 5.5 |

The feature gives a refused request a token. A retry on another model that sends the token as `fallback_credit_token` is billed as if the conversation had been on that model from the beginning. Send the `fallback-credit-2026-07-01` beta header on the first request and on the retry.